"Best" in a `/claude-api hillclimb` status table means the round with the top test score, whatever its position or price. The example table for a Claude-powered app shows this. Round 1 added a when-to-search rule and scored 0.70 on test and 0.73 on train at $2.97 per run. Round 2 set `effort=medium` and scored 0.68 on test and 0.71 on train at $1.40 per run. Round 1 holds the title, although round 2 is both newer and cheaper.